Terraform `output` blocks can surface the two IDs that a Claude Managed Agents session needs, one for the agent and one for the environment. With the Anthropic Terraform provider (beta), each output reads the `id` attribute of a resource. In this example, the agent resource is labeled `assistant` and the environment resource is labeled `sandbox`:

```hcl
output "agent_id" {
  value = anthropic_beta_agent.assistant.id
}

output "environment_id" {
  value = anthropic_beta_environment.sandbox.id
}
```